`CODE_OF_CONDUCT.md` in Anthropic's GitHub repository anthropics/claude-code-playground ends by sending readers to two pages on the website of the Contributor Covenant, the document from which the repository's Code of Conduct is adapted. The FAQ at https://www.contributor-covenant.org/faq is given for answers to common questions about the code of conduct. The page at https://www.contributor-covenant.org/translations is named as the place where translations are available.